Autocomplete offers no "Agent Platform" class when the developer of a Go-based parking-meter support bot looks through the Anthropic SDK. The bot is meant to use Claude Models on Google Cloud (Google managed), where Google operates Claude models as part of Agent Platform, and the developer is close to writing raw HTTP calls.

The SDK has a client for this offering, and the word to search for is `Vertex`. In every SDK the client name contains it, all lowercase in Go. The client is `AnthropicVertex`, and these languages name it differently:

- Go: `vertex.WithGoogleAuth()`
- C#: `AnthropicVertexClient`
- Java: `VertexBackend`
- PHP: `Anthropic\Vertex\Client`
- Ruby: `Anthropic::VertexClient`

The support bot uses `vertex.WithGoogleAuth()`. Go's `googlecloud.NewClient()` may look like the natural choice, but it calls the other offering, Claude Models on Google Cloud (Anthropic managed).